Whether a model counts as one of the Covered Models affects how zero data retention works for PDF requests to Claude, because those models are subject to restrictions. The feature itself, PDF processing on Claude Platform, is eligible. Both halves belong together when describing it: PDF support qualifies for zero data retention, abbreviated ZDR, and Covered Models are the stated exception to keep in view.